Tom just moved from a Linux workstation to a MacBook. In Claude Code, the key combinations he used to jump between words and to change models no longer respond, though the one for extended thinking still works. He suspects a broken install.

The cause is a terminal setting. Claude Code's keyboard shortcuts may vary by platform and terminal, and on macOS several Option/Alt shortcuts require Option to be configured as Meta in the terminal:

- `Alt+B`, move back one word
- `Alt+F`, move forward one word
- `Alt+D`, delete to the end of the word
- `Alt+Y`, cycle paste history after `Ctrl+Y`
- `Alt+P`, switch model

`Option+T`, which toggles extended thinking, works on macOS without that configuration, which explains the mismatch. Tom fixes the rest by setting Option as Meta in the terminal he uses.